During a code review, Felipe notices that his team's Claude Tag cleanup service reads a field called `id` after unlinking a Bundle from a Slack workspace. The same reply holds a second field with an identical value, and he wonders which one the service should depend on.

The reply is the `BetaClaudeTagDeletedBundleTarget` object from Detach Bundle, the beta Claude API organization endpoint `DELETE /v1/organizations/claude_tag/bundles/{bundle_id}/targets/{target_id}`. Its `id` field is deprecated, and `bundle_target_id` replaces it. The two always have the same value: the identifier that the Bundle Target, the attachment between the Bundle and the channel or workspace, had.

```json
{
  "id": "id",
  "bundle_target_id": "bundle_target_id",
  "type": "bundle_target_deleted"
}
```

Felipe can switch the service to read `bundle_target_id`, and the values it records stay the same.